A volunteer at a community food bank has been handed the sign-up app that a former member built on Supabase. He needs to find out how many families registered last month, add a column for household size, put a small piece of server code live, and change how volunteers log in.

All four jobs fall within what the Supabase connector lets Claude do. Through it, Claude can execute SQL queries on PostgreSQL databases, which answers the registration count. It can design and modify table schemas, meaning the structure of columns in a table, which covers the new household field. It can deploy serverless edge functions for the server code, and it can configure user authentication for the login change. He adds the Supabase connector from its Claude marketplace listing and asks Claude for each task in turn.